**Loose ends once the new server is running**

A running server doesn't mark the end of an upgrade of self-hosted Claude Managed Agents. What remains depends on the platform.

On Kubernetes, the dispatcher, which manages sandboxes, was scaled to zero before the backup, and upgrading the server chart doesn't bring it back. The sandbox chart upgrade does that, and it must wait until the server chart upgrade has succeeded:

```bash
helm upgrade cma kubernetes/chart --namespace cma -f cma-values.yaml --wait
```

A deployment with three environments runs this three times, substituting each environment's Helm release name, namespace and sandbox values file. The exception is GKE 1.36.3-gke.1767000 or later with sandboxes on the `v1alpha1` API, where steps specific to the GKE version apply in place of this command.

After both charts are upgraded, anyone who reaches the server by way of `kubectl port-forward` restarts that command. This closes the start of the new release on Kubernetes.

On Docker Compose, the loose end is the old Compose directory. An operator tidying up might go there and run `docker compose down -v`, expecting to clear out a retired stack. The two directories control a single stack, so the command deletes the database whether it is issued from the old directory or the new one. The old archive, images and settings are also worth keeping, because a rollback uses them.

Both platforms finish with the same check. The operator starts a session and has the agent run a command. A command that runs clears clients to send messages again and clears the team to finish postponed changes, for example replacing exposed secrets. A release that doesn't start, or a command that doesn't run, calls for troubleshooting, followed by a rollback if the cause can't be fixed.